The beta headers `agent-memory-2026-07-22` and `managed-agents-2026-04-01` can't share a Claude Managed Agents memory store request (memory stores are the beta collections of documents kept across sessions). The Claude API, Claude Platform on AWS and Claude Models on Google Cloud (Anthropic managed) answer the combination with a `400` error. If your code sets headers explicitly, put `agent-memory-2026-07-22` in place of `managed-agents-2026-04-01` on these calls. Amazon Bedrock differs: send only `managed-agents-2026-04-01` there.